**Member: sponsorship and approval in the MCP project**

Member is the role for established, active contributors in the Model Context Protocol (MCP) project. A nominee for Member can be sponsored in either of two ways: by 2 Members or Maintainers who come from different organizations, or by 1 Core Maintainer or Lead Maintainer. Approval works by no-objection, so the nomination succeeds when existing Members raise no objection within 7 days.